**How does Claude find out which functions my app has? Do I describe them inside the user's message?**

They go in a separate `tools` array that the Claude API request carries alongside the user message. In Anthropic's "Build a tool-using agent" tutorial, every tool has a `name`, a `description` and an `input_schema`, which is a JSON Schema object describing the arguments Claude should pass. With the Python SDK:

```python
import anthropic

client = anthropic.Anthropic()

tools = [
    {
        "name": "list_calendar_events",
        "description": "List all calendar events on a given date.",
        "input_schema": {
            "type": "object",
            "properties": {"date": {"type": "string", "format": "date"}},
            "required": ["date"],
        },
    }
]

response = client.messages.create(
    model="claude-opus-5-6",
    max_tokens=1024,
    tools=tools,
    messages=[{"role": "user", "content": "What do I have on March 30, 2026?"}],
)
```

Schemas aren't limited to flat strings. The tutorial's `create_calendar_event` tool uses nested objects, arrays and optional fields.